**Q: I flattened my agent into one Batch API request that must end in a decision tool call. Surely I should force it with `tool_choice`?**

The Claude Cookbook cost-optimization guide (August 2026) deliberately left `tool_choice` out of its batched one-shot Sonnet request, because forcing a tool call suppresses the thinking pass. That pass matters here: one request carries all the thinking that a multi-turn loop would have spread out, which is also why the guide set `max_tokens` to 16,000. The user message instead told the model to decide by calling exactly one terminal (decision) tool. The relevant `params` in the Python SDK were:

```python
"max_tokens": 16_000,
"thinking": {"type": "adaptive"},
"output_config": {"effort": "medium"},
"tools": terminal_tools,  # no tool_choice
```